Claude Science now lives inside Claude, where it is available to turn on. The standalone Claude Science desktop app has closed. People who worked in that app before can bring their earlier work along by adding it to Claude at claude.ai/move-claude-science, and a migration FAQ is also available for questions about the move.